Where did a given number in a Claude workspace's rate limits listing come from? A limit of 1000 requests per minute beside an `org_limit` of 4000 was stored on the workspace as an override, and it is marked `{"type": "workspace"}`. An inherited limit repeats the organization's figure, so `value` and `org_limit` are equal, and it is marked `{"type": "organization"}`. The Rate Limits API (Admin API) puts that marker in the `source` field, next to `type`, `value` and `org_limit`. Inherited limits are listed when the request passes `include_inherited=true`.